A roofing contractor leaves a customer's house with a phone full of pictures and the job clear in his head. Writing it up and working out a price usually waits until the weekend.

The proposal workflow in Claude for small business, Anthropic's set of ready-to-run workflows for owners, shortens that step. He sends Claude a voice memo and the photos from his site visit. Claude returns a proposal in his own format. The pricing comes from his last three deals, so it reflects what he has recently charged. The proposal is ready for signature once he approves it, which keeps the final decision with him: Claude drafts and prepares, and the owner signs off. To use it, he installs the Small Business plugin and picks this workflow among the things that Claude handles.